Apollo Skills, a plugin of Apollo GraphQL agent skills for Claude Code, addresses three subject areas in addition to individual Apollo products. According to its listing in the Claude plugin marketplace, it "Covers schema design, query optimization, and GraphQL best practices." These topics sit alongside its skills for tools such as Apollo Client and Apollo Server.